**The Files API and the `files-api-2025-04-14` header**

The Files API has been out of beta on the Claude API since August 19, 2026. Requests to the `/v1/files` endpoints no longer require the `files-api-2025-04-14` beta header, and neither do Messages API requests that reference an uploaded file. The header still has an effect: a `/v1/files` request that sends it keeps working and gets the previous response format. This is the line to drop when migrating:

```
anthropic-beta: files-api-2025-04-14
```